Which settings can be left blank? The developer of a bike-share support bot asks this while reviewing C# startup code, where a colleague hardcoded the Claude API address "just in case" and left the credential for later.

That is backward for the Anthropic C# SDK. The `BaseUrl` option of `AnthropicClient` already defaults to `"https://api.anthropic.com"`, so the hardcoded address can be deleted. When the bot must talk to a different address, either the property or the `ANTHROPIC_BASE_URL` environment variable changes it:

```csharp
AnthropicClient client = new() { BaseUrl = "https://example.com" };
```

The credential options `ApiKey` and `AuthToken` have no default value. The bot needs one set in code or through `ANTHROPIC_API_KEY` or `ANTHROPIC_AUTH_TOKEN`, unless the client can find a credential from a CLI sign-in or Workload Identity Federation. With no credential at all, the API returns a 401 error.